**`default_config.enabled` for the agent toolset**

`tools.agent_toolset_20260401.default_config.enabled` is a Boolean in the `anthropic_beta_agent` resource of the Anthropic Terraform provider. It sets whether tools are enabled and available to Claude by default, and it defaults to true if not specified. Removing the attribute from the configuration keeps the current value. However, editing or moving the list entry can reset it.

```terraform
tools = [{
  agent_toolset_20260401 = {
    default_config = { enabled = false }
  }
}]
```